**Review Checklist: Spotting Outdated Zoom MCP Examples**

The Zoom plugin for Claude (`partner-built/zoom-plugin` in anthropics/knowledge-work-plugins) includes a tool reference that flags several ways older examples for its Zoom MCP (Model Context Protocol) servers have gone stale. An inherited example can be checked against four questions.

1. **Does it call a tool the server did not expose?** When the main Zoom MCP server was probed for the reference, older inferred names such as `list_meetings`, `get_meeting`, `create_meeting`, `get_user_profile`, `list_available_tools` and `get_tool_details` were absent.

2. **Does it use old parameter names?** Examples containing `query`, `startDate`, `endDate` or `pageSize` should not be relied on. The current live schema uses `q`, `from`, `to` and `page_size`.

3. **Does it create Zoom Docs through the main server?** Routing Docs creation through `zoom-mcp` is an older pattern. The plugin now has a dedicated `zoom-docs-mcp` server, with the documented tools `create_file_with_content` and `get_file_content`. The creation tool works under the scope (permission) `docs:write:import` and builds a document from the required Markdown string `content`. It also accepts an optional `file_name` and an optional `parent_id`, and a document created without `parent_id` lands under My Docs. Success returns `file_id` and `file_link`.

4. **Does it discover tools through a Zoom utility tool?** Discovery runs through `tools/list`, a call in the MCP protocol itself, and not through any dedicated Zoom tool.

For cases this checklist does not settle, the reference names the live `tools/list` response as the authoritative source for the current tools and their schemas. Re-running that call shows whether the tool list has changed.